Which regions can run Claude Haiku 5.5 through Amazon Bedrock? AWS answers that endpoint by endpoint in its model card for Claude Haiku 5.5. Once a team on the `bedrock-mantle` endpoint has checked its region there, the ID edit itself is small. The Claude Haiku 4.5 value `anthropic.claude-haiku-4-5` comes out, and `anthropic.claude-haiku-5-5` goes in.